A community radio producer logs listener song requests and keeps mangling the quotes in long JSON request bodies typed at the shell. He wants the artist and title back as clean data.

The `ant` CLI takes the request as YAML through a heredoc. To use JSON outputs, which make Claude's response follow a schema, he nests `format` under `output_config` with `type: json_schema` and a `schema`:

```bash
ant messages create <<'YAML'
model: claude-opus-5-6
max_tokens: 1024
messages:
  - role: user
    content: >-
      Extract the request: Please play Night Ferry by The Lanterns.
output_config:
  format:
    type: json_schema
    schema:
      type: object
      properties:
        artist: {type: string}
        title: {type: string}
      required: [artist, title]
      additionalProperties: false
YAML
```

The schema declares its `properties`, names both in `required`, and sets `additionalProperties: false`. Claude's JSON comes back in the response's text content block.